Suppose an application started a session through the API of a self-hosted Claude Managed Agents server, and you want to view it in a browser. The server's console can open it, provided your role lets you see it. Go to the sidebar, choose **Sessions**, and pick the session you want.